**Acting on one part of a screenshot, chart or form with Claude**

Some programs need to know where an element sits in a picture as well as what it is. A chart parser has to isolate individual chart elements, and a form extractor needs the position of each field. OCR pipelines and tools that find UI elements in screenshots share the requirement. Claude's vision covers these jobs by locating and labeling image regions, and it can report each location as a bounding box, a set of coordinates marking the rectangle around the element.